# Questions and answers: building a prompt evaluation on Claude Managed Agents (Python SDK)

**How can two versions of an agent's prompt be compared?**
Run the same labelled test set through each. The Claude Cookbook tutorial on prompt versioning and rollback, published April 7, 2026, uses 20 support tickets spread over 4 teams. Every ticket gets a separate session, and hits are counted per team, so a regression between v1 and v2 shows up in the team that it affects.

**Which form of the `agent` argument belongs in the harness?**
Use `agent={"type": "agent", "id": AGENT_ID, "version": version}` on `client.beta.sessions.create`. It fixes the session to one exact version, as a controlled comparison requires. The string form `agent=AGENT_ID` follows the latest version and could not score v1 once v2 exists.

**How does the harness know that a session has finished?**
One way is polling. Fetch the events and check whether the final one has the type `session.status_idle`:

```python
events = client.beta.sessions.events.list(session.id).data
done = bool(events) and events[-1].type == "session.status_idle"
```

Repeat the check inside a loop with a deadline. The tutorial sleeps one second between polls and raises `TimeoutError` after 60 seconds.

**Where is the agent's answer?**
It is in the `agent.message` events. Filter for them, concatenate the `text` of their `content` blocks, and parse the result when the prompt asks for raw JSON:

```python
agent_events = [e for e in events if e.type == "agent.message"]
reply = "".join(b.text for e in agent_events for b in e.content)
verdict = json.loads(reply)
```

**What happens to the sessions afterward?**
Each one can be archived with `client.beta.sessions.archive(session.id)`. The tutorial places that call in a `finally` block, so the archive is attempted even when a ticket times out.